Volunteer coordinators drop whatever they have into a food bank's scheduling assistant: a handbook in Word, a shift roster in Excel, a donor pickup list exported as CSV, setup notes in Markdown. Answers should point to the lines that back them up, and the developer needs a rule for each format.

The Claude API citations feature reads from `document` blocks, and the `document` block doesn't support file types such as .docx and .xlsx. Those two need converting to plain text first, with the content included directly in the message content. Text placed in a document's `source` can be cited:

```json
{
  "type": "document",
  "source": { "type": "text", "media_type": "text/plain", "data": "Converted handbook text..." },
  "citations": { "enabled": true }
}
```

The .csv and .md files are already plain text. They can also be uploaded through the Files API, with the content type set explicitly to `text/plain`.